ChartMogul's MCP server, offered as a plugin in the Claude marketplace, accepts questions in natural language. Its marketplace listing names the subjects a user can analyze this way: MRR (monthly recurring revenue), ARR (annual recurring revenue), churn, retention, cohorts, subscriptions, revenue trends and customer activity. The description of these capabilities comes from the listing itself.